`call failed`, `no usable reply`, `session not reviewed`, and `session left out` are server log lines that name the sessions risk detection didn't review on a self-hosted Claude Managed Agents server. The console page gives only a count, such as **Last checked 6 of 9 sessions**. If the gap in that count grows, the server might have lost access to the model. Sessions are also left out when they're too large or when the check reached a limit.